**How to get a chart from your data warehouse with Claude Tag**

These steps assume that Claude Tag has been added to your channel as @Claude and is connected to your team's data warehouse.

1. **Go to the thread where the discussion is happening.** Ask there each time you need a number from the warehouse.

2. **Name the metric and the time period.** A request such as "@Claude chart weekly signups for the last quarter" contains both.

3. **Point back to earlier messages instead of repeating them.** Claude reads the whole thread it is asked in. If a teammate described a customer segment a few replies up, you can write "use the segment described above" without explaining it again.

4. **Look for two artifacts.** Claude runs the query and posts both the chart and the query in the thread. Having the query next to the chart lets the metric's owners see how the figure was counted.

5. **Correct the chart by replying.** Corrections aren't limited to the person who asked. Any team member can reply in the thread with a fix, and Claude redraws the chart from it.

6. **Keep follow-ups in the thread, and keep them brief.** Claude Tag handles a thread as one continuing conversation in which every reply builds on the one before, so "now by month" is enough as a follow-up to the signups chart.

When you move to a different task, give it a thread of its own. A question about another metric for another discussion belongs in a separate thread from the signups one.